Get Plugin (`GET /v1/organizations/plugins/{plugin_id}`), in the Claude API's Plugins API for Claude Enterprise organizations, accepts two kinds of credential. One is an Admin API key that carries either the `read:plugins` scope or the `read:org_audit` scope. The other is a Compliance Access Key with the `read:compliance_org_data` scope. The second option has a condition attached: `read:compliance_org_data` is accepted only while the Compliance API is enabled.